**How the redshift-api skill addresses the Amazon Redshift Data API**

The redshift plugin in Anthropic's claude-tag-plugins GitHub repository contains a skill named redshift-api, whose reference has Claude call the Amazon Redshift Data API over raw HTTP. The AWS CLI offers `aws redshift-data <action>`, which wraps the same request shapes with kebab-case flags such as `--cluster-identifier`, but the CLI is not available in that runtime.

One URL serves every operation: `https://redshift-data.${AWS_DEFAULT_REGION}.amazonaws.com/`. Each call is a `POST /`, and the operation, called an action, is named in a header.

```
Content-Type: application/x-amz-json-1.1
X-Amz-Target: RedshiftData.<Action>
Authorization: placeholder
```

The `Authorization` value is sent as a placeholder, and the runtime replaces it with a real AWS request signature.

Actions that connect to the database carry connection fields in the request body. These consist of exactly one target, one auth method and the required `Database` field, which names the database to connect through. A provisioned cluster is targeted with `ClusterIdentifier` and paired with either `DbUser` or `SecretArn`. Serverless is targeted with `WorkgroupName`, authenticates through IAM, and can optionally be paired with `SecretArn`.

The two credential fields differ in reach. `DbUser` obtains temporary credentials via `GetClusterCredentials` and works for provisioned clusters only. `SecretArn` identifies a Secrets Manager secret holding `{username,password}` and works with either target. A request that sends both `ClusterIdentifier` and `WorkgroupName`, or that sends a `DbUser` with a `WorkgroupName`, returns `ValidationException`.